**Choosing between direct edits and tracked changes in Word files**

Whose document it is, and what kind of document, decides how Claude is told to edit it. A legal, academic, business or government file must be edited with tracked changes, under what is called the "Redlining workflow". That same workflow is the recommended default, though not mandatory, whenever the file belongs to someone else. "Basic OOXML editing" is the route for small changes to one's own document. These rules form the editing branch of the decision tree in the docx skill of Anthropic's claude-agent-sdk-demos repository.